The clinical-trial-protocol skill in anthropics/healthcare, through its Step 3 subskill, has Claude list any required pre-medications for a drug trial. Examples are antihistamines, antipyretics, antiemetics and corticosteroids. Each entry gives the drug name, dose, route, timing relative to the study intervention and a rationale, such as preventing infusion reactions or nausea. Supportive care medications for expected toxicities are listed too, with criteria for use; these include growth factors (G-CSF, erythropoietin) and antiviral, antifungal or PCP prophylaxis. The skill's README says generated protocols are preliminary and are not medical advice.